**Getting the results of a beta message batch in Go**

Batch results come from GET /v1/messages/batches/{message_batch_id}/results, and Anthropic's Go SDK delivers them as a stream of `anthropic.BetaMessageBatchIndividualResponse` values in its beta namespace. There is no `(value, error)` pair in this signature, unlike the rest of the beta batch methods; the only thing returned is a `*jsonl.Stream`. The method that produces the stream is `ResultsStreaming` on `client.Beta.Messages.Batches`.

```go
client.Beta.Messages.Batches.ResultsStreaming(ctx context.Context, messageBatchID string, query anthropic.BetaMessageBatchResultsParams) *jsonl.Stream[anthropic.BetaMessageBatchIndividualResponse]
```